The take-over pattern on the Claude API's SDK tool runner (beta) means inspecting a tool call in the message the runner yields, then sending the assistant message and a `tool_result` for every call yourself. Its power to stop the tool function varies by SDK. In Java and Ruby it stops the function. In TypeScript and PHP it stops the function only when every call gets a `tool_result`. In Python and C# the function runs anyway, and Go has no take-over. For those last three SDKs, put the gate inside the tool function.